Pipeline risk, stakeholder engagement, and next steps are the three topics that one Claude marketplace plugin invites users to raise with Claude about their deals and accounts. Someone might ask about the risk in the pipeline, how engaged the stakeholders on an account are, or what should happen next on a deal. The plugin offering these questions is Backstory, which links Claude to a team's deal and account history.